Whatever HTTP status code Zoom Scribe answers with is the status code that a caller of the Zoom plugin's Node.js transcription proxy receives. The body passes through too: the proxy obtains it with `await response.text()` and sends that text back labeled as `application/json`. This pass-through behavior belongs to the Fast Mode Node Example in Anthropic's knowledge-work-plugins repository, and it comes down to one chained Express call.

```js
res.status(response.status).type('application/json').send(text);
```